**How should I cut thinking on Claude Sonnet 5.6?**

*I planned to tell it to answer directly, as I would with any model. My app does a lot of multistep pricing math, if that matters.*

It does matter. On Claude Sonnet 5.6, asking for a direct answer can cause mistakes in multistep calculations, so a generic instruction of that kind is risky for your pricing workload. The model uses adaptive thinking, meaning it decides for each request whether to reason and for how long, and it has its own recommended way to reduce that reasoning. Take the system prompt text provided in the Claude Sonnet 5.6 prompting guide and start the conversation with it.